A travel-booking back office has staff approve each agent action in turn. Occasionally the client crashes after a slow approval, when the reply it sends is rejected.

In Claude Managed Agents (beta), a late custom tool result can be refused. The Python SDK raises `anthropic.BadRequestError`, so wrap the answering code. Here `event` is an approved `agent.custom_tool_use` and `call_tool` is the office's own function:

```python
try:
    result = call_tool(event.name, event.input)
    client.beta.sessions.events.send(session_id, events=[{
        "type": "user.custom_tool_result",
        "custom_tool_use_id": event.id,
        "content": [{"type": "text", "text": result}],
    }])
except anthropic.BadRequestError as error:
    print(f"Answer to {event.name} refused: {error.message}")
```

The confirmation step belongs inside the same `try`. A client that handles one call at a time also makes other calls wait during an approval. If the call closes meanwhile, such as after an interrupt or when the server archives its thread, such a client still runs the tool.